The Greenhouse connector for Claude, built on the official Greenhouse MCP server, links Claude to a Greenhouse recruiting workspace. Its Claude marketplace listing names the records it covers: candidates, applications, jobs, interviews, scorecards, offers and more. For these, the listing describes three kinds of action, namely searching, analyzing and updating, all requested in plain language.